Basic facts about a company, such as its founding story, headquarters, employee count, products and key customers, are recorded after three rounds of gathering. The website comes first, for About and product pages, case studies and key metrics. Public companies then have their latest 10-K (from SEC EDGAR), most recent 10-Q and latest DEF 14A proxy downloaded, with filing dates noted. Earnings materials follow: the latest transcript, the most recent investor presentation and the last 12 months of press releases. This sequence is Step 1 (Initial Data Collection) of company research in the initiating-coverage skill, in Anthropic's repository anthropics/financial-services.